Two teams at an insurance software company each wrote a tool against the Plugins API of their Claude Enterprise organization. One refreshes a dashboard by reading the Plugin list, and the other sends validation requests from a build pipeline. Hana, who owns the dashboard, assumed that her tool had a request allowance of its own.

It does not. List Plugins (`GET /v1/organizations/plugins`) has a rate limit of 300 requests per minute, and all Plugins API `GET` and validation requests share that limit. It is counted for the organization the key was created in, or for the parent organization if the key has no organization of its own. Hana and the pipeline team need to keep their combined traffic within 300 per minute.

The Plugins API is unavailable to Claude Platform (Claude Console) organizations and organizations with HIPAA readiness enabled.